Gus manages a bike repair shop and would rather download his reports as files than read them in the chat. The brand-style skill in Anthropic's Small Business plugin lets him choose how outputs arrive, through a multiple-choice question with six options. Visual artifacts, the default, are styled pages viewed in place. Word docs are DOCX files to download, and Markdown means plain .md files to download. Notion creates pages in his Notion workspace, and Canva creates Canva Docs in his Canva account; each of those needs its connector. The sixth, "best for the skill," lets each skill pick what fits its job. Gus can pick Word docs or Markdown. The question isn't always asked: Claude is told to skip it when the owner only came to change colors and a preference is already stored.